**In what order do `iss` and `issuer_url` change when an identity provider goes HTTPS? This is self-hosted Claude Managed Agents 0.16.0, upgrade pending.**

They change together. Update the provider's `iss` claim and the running release's `issuer_url` at the same time, because your server refuses all of that provider's tokens for as long as the two differ. Afterwards, set the same `issuer_url` in the new release's settings.

The move is required: when you upgrade from 0.17.0 or earlier, the new release doesn't start while an `issuer_url` begins with `http://`. Only the quickstart's mock sign-in provider is exempt. Before the switch, confirm that callers keep the same subjects at the HTTPS address, and add the HTTPS URL to rules that match the issuer's URL.